**`thread_not_found` with async tools**

`thread_not_found` is the code of a 404 error that the Claude Messages API can return when a continue request on a message thread sends an async tool result. A continue request is any request after the one that created the thread. The error can appear even on a thread that you have just used, so plan for it each time you send a late result (a result for an earlier call). Some threads accept no late results at all, and this error is the only thing that tells you so.